**Why an uploaded file is called `unnamed` or has lost its folders**

If a file uploaded to the Claude API shows up with a name beginning `unnamed`, the multipart part was sent with no `filename` or an empty one. Any extension after `unnamed` is derived from the stored `mime_type` and is added only when known. If directory names have vanished from a name, that is because everything before the last path component is discarded. Both behaviors are rules of the `file` parameter of the beta Upload File method, `POST /v1/files`.